The shopping agent in anthropics/commerce-agents is the customer-facing one of the repository's two agents built on Claude. It searches, compares, plans, fills the cart, answers questions about orders and policies, and remembers what a customer tells it. It has five flows, which are the skills in `shopping-agent/skills/`. A deployment connects it to real data by implementing `StorefrontBackend` over its catalog, cart, order and policy systems.